`web_search_20250305` is a web search tool type in the Claude Messages API. A request declares it in the `tools` array with `type: "web_search_20250305"` and `name: "web_search"`, the name the model calls it by. Eight further fields are optional: `allowed_callers`, `allowed_domains`, `blocked_domains`, `cache_control`, `defer_loading`, `max_uses`, `strict` and `user_location`. The two domain lists cannot be combined on one entry. A minimal declaration looks like this:

```json
"tools": [
  {"type": "web_search_20250305", "name": "web_search"}
]
```